**How do I apply the values change after enabling file copying?**

*New to Helm here. I set `sandbox.files.enabled` to `true` in our sandbox values file for self-hosted Claude Managed Agents on Kubernetes. What makes it take effect?*

Upgrade the sandbox chart. From the top directory of the archive for your running release, the command looks like this:

```bash
helm upgrade cma kubernetes/chart --namespace cma -f cma-values.yaml --wait
```

In that example, the first `cma` is the Helm release name, the second is the namespace, and `cma-values.yaml` is the values file. Run the upgrade once per environment, substituting that environment's own release name, namespace, and values files, and include any `--set` options it uses. File copying is part of the Files API preview on self-hosted servers.